To parse Claude usage into typed records, the developer of a stock-photo captioning tool needs the exact field names. Her panel should show input, output, cached tokens, web searches and the age of the data.

The Usage and Cost Analytics API (beta) returns these from `GET /v1/organizations/analytics/usage`. At the top level, `data` holds the rows, `has_more` and the `next_page` token handle paging, and `data_refreshed_at` is a timestamp. Each row carries a `usage` object:

```json
{
  "uncached_input_tokens": 1284500,
  "cache_creation": {
    "ephemeral_1h_input_tokens": 0,
    "ephemeral_5m_input_tokens": 215300
  },
  "cache_read_input_tokens": 3200000,
  "output_tokens": 891000,
  "total_tokens": 5590800,
  "server_tool_use": {
    "web_search_requests": 12
  },
  "requests": 4210
}
```

Her parser has two nested objects to handle. The 5m and 1h counts sit under `cache_creation`, and `web_search_requests` sits under `server_tool_use`. The `requests` field is the request count.